**Q: Our students rotate out every term, and the changeover is always messy. What does Claude for Law School Clinics offer for the start and end of a semester?**

Anthropic's plugin has a command for each end. New students run `/ramp`, a semester onboarding that covers clinic procedures, a tool walkthrough and practice exercises. It doesn't replace the professor's own orientation. At the end of the term, `/semester-handoff` handles offboarding by producing per-case handoff memos for the next cohort. The handoff command doesn't close cases. A case that is closing at semester end gets a final internal status memo through `/status internal` and is marked closed in the handoff document.